**Bug hunt: five defects in a Python drain**

The snippet below is meant to empty the work queue of a Claude Managed Agents self-hosted environment after a webhook has woken the process. It uses the Python SDK's `AsyncAnthropic` client and runs under a framework that may garbage-collect unreferenced tasks. Find five things to change before reading the answers.

```python
async def drain() -> None:
    async for work in client.beta.environments.work.poller(
        environment_id=environment_id,
        environment_key=environment_key,
        block_ms=None,
        reclaim_older_than_ms=2000,
        drain=False,
        auto_stop=True,
    ):
        if work.data.type == "session":
            await client.beta.environments.work.worker(workdir="/workspace").handle_item(
                work_id=work.id,
                environment_id=environment_id,
                session_id=work.data.id,
                environment_key=environment_key,
            )

# in the webhook handler
asyncio.create_task(drain())
```

**Answers**

1. `drain` should be `True`, the setting that ends iteration once the queue is empty. The neighboring `block_ms=None` (non-blocking) and `reclaim_older_than_ms=2000` are already right.
2. `auto_stop` should be `False`. Force-stopping the item is something `handle_item` does itself, so the poller should not post a stop signal.
3. The `if` line is unnecessary. Non-session work items are skipped inside `handle_item`, and the loop can hand over everything it receives.
4. The call passes four arguments where five are expected. Add `work_secret=work.secret` next to `work_id`, `environment_id`, `session_id` and `environment_key`. The worker uses the secret to mount the session's memory stores, and a session that has any fails at claim time when the value is absent.
5. The task is created and then dropped. Store what `asyncio.create_task(drain())` returns, and keep the process alive after the acknowledgement until the drain has finished.